How much packaged know-how can an appliance-support product load at once? Its developer plans three agents in one session, covering kitchen, laundry and climate equipment, each with 200 different repair guides. Since 200 seems modest for one agent, he expects no trouble.

In Claude Managed Agents each guide would be a skill, a reusable, filesystem-based resource that gives an agent domain expertise. The maximum is 500 skills per session, counted once across all of the session's agents. The limit belongs to the session, so adding agents does not add capacity. Three sets of 200 distinct skills make 600, which is over the cap.

He can merge closely related guides into broader skills until the total is 500 or fewer. Alternatively, he can run a product family in its own session, with only that family's guides in the agent's `skills` array.